**Q: Does Anthropic's portfolio-monitoring skill look at anything beyond the financials, like customers or staffing? And where would it get those numbers?**

It does. Besides its financial metrics, the portfolio-monitoring skill in the valuation-reviewer plugin of anthropics/financial-services lists four lines of operational KPIs (key performance indicators):

- Customer count and revenue per customer
- Employee headcount and revenue per employee
- Backlog or pipeline
- Churn or retention rates

For these operational measures, the skill tells Claude to ask the user or to infer them from the data. They are handled in the second step of the workflow, KPI extraction and variance analysis, where the skill says the metrics should be adapted to the company's sector.